**Contact sales** on the Rate limits page of the Claude Console signals that an organization on Claude Models on Google Cloud (Anthropic managed) can't use the higher-limits form. This affects organizations with HIPAA readiness enabled, a zero data retention (ZDR) arrangement, or customer-managed encryption keys (CMEK) turned on. Alternatively, the form may open and then show an error on sending. Such organizations contact their Anthropic account representative or sales at https://claude.com/contact-sales, a route that is also open to any other organization.